`MessageCreateParams::new` in the Anthropic Rust SDK builds the Messages API request that carries a question about an uploaded file. The question is one user message holding two blocks: a reference to the Files API upload and the text of the request. Here `file` is the value returned by `client.files().upload(...)`, the model is `claude-opus-5-6`, and `.text()` yields the reply for printing.

```rust
let question = MessageParam::user([
    DocumentBlockParam::from_file_id(&file.id).into(),
    ContentBlockParam::text("Summarize this report."),
]);
let params = MessageCreateParams::new("claude-opus-5-6", [question], 16000);
println!("{}", client.messages().create(params).await?.text());
```